**`client.messages.create` in the Deepgram notebook**

`client.messages.create` is the Anthropic Python SDK call that generates the interview questions in the Claude Cookbook's Deepgram notebook, published April 10, 2024. It receives four arguments: `model` is `"claude-opus-5-5"`, `max_tokens` is `1000`, `system` holds the prompt describing what kind of questions to write, and `messages` is `formatted_messages`, a list with one user message containing the transcript. The system text is shortened to `"..."` here.

```python
response = client.messages.create(
    model="claude-opus-5-5",
    max_tokens=1000,
    system="...",
    messages=formatted_messages,
)
```